**Briefing: manuals and regulations in six states' Medicaid policy**

The fraud-detection skill in Anthropic's anthropics/healthcare repository tracks state Medicaid policy in a checklist, `state-policy/STATES.md`. Its notes show that in several states part of the policy lives in state regulations and not in a provider manual.

**Ohio and Maryland have no central manual.** The checklist describes Ohio's policy as the OAC 5160-xx chapters, published in HTML, together with ODM billing-guideline PDFs, and it notes that `static/*` paths need a browser. Maryland has no manual hub. Its policy consists of the COMAR 10.09.xx chapters in per-section HTML plus scattered MDH manual and fee-schedule PDFs, which the command-line tool curl fetches without a login.

**New Jersey separates billing documents from manuals.** The NJMMIS Billing Supplements cover 28 provider types behind an ASP.NET dropdown postback, and curl can fetch their PDFs at `?document=<file>.pdf`. The state's true manuals, in the checklist's words, are N.J.A.C. 10:49+ on LexisNexis, available in HTML only.

**Tennessee's documents sit in three places.** TennCare is fully managed-care and publishes about 47 short policy PDFs that curl retrieves. Rules chapter 1200-13 is hosted on tnsosfiles (S3) and returns 403 errors, which refuse the request. Four legacy TCMIS manuals sit behind an ASP dropdown.

**Massachusetts and Virginia organize policy by manual.** The MassHealth Provider Manual Series has about 50 type-specific manuals, and each carries the 130 CMR regulations as Subchapter 4 and the codes as Subchapter 6, with every document offered as a PDF and DOCX pair. Virginia's DMAS MES library holds 22 per-service manuals made of Chapter I–VI PDFs. Chapters I and III are shared, and the PDF URLs embed revision dates.